**What a Claude Agent SDK plugin can contain**

A plugin, meaning a shareable package that extends Claude Code, can carry four kinds of component when the Claude Agent SDK loads it:

- **Skills** are capabilities that Claude invokes autonomously when they are relevant.
- **Agents** are specialized subagents for specific tasks.
- **Hooks** are event handlers that respond to tool use and other events.
- **MCP servers** are integrations with external tools through the Model Context Protocol.